**Q: Which patent filing strategies does ip-legal invention-intake recognize, and what do they affect?**

Four are named in the `/ip-legal:invention-intake` skill from Anthropic's claude-for-legal repository: offensive, defensive, hybrid, and licensing-revenue. An offensive strategy means building an assertion portfolio. A defensive strategy means filing to protect freedom to operate. The skill has Claude take the company's strategy from the practice profile, the plugin's `CLAUDE.md` file, which it reads before the invention disclosure. According to the skill, this strategy determines the strategic-value bar, the threshold an invention has to meet on strategic value, which is one of the screens applied to the disclosure.